The `trade-study-report` skill in Anthropic's Claude for Manufacturing plugin loads four reference files at set points in its seven steps. `reference/matrix-and-scoring.md` serves Steps 1 to 3: validating the matrix, citing scores, normalization and criterion direction. `reference/sensitivity-analysis.md` is loaded for Step 4, always, before ranking is presented as final. `reference/decision-memo.md` covers Steps 5 to 7: constraint compliance, the memo and the comparison table. The shared contract `../../shared/contracts/variant-manifest.md` is loaded at Step 2 for reading scores from a generated or hand-authored manifest.